Datapack-builder, a skill in the investment-banking plugin of Anthropic's financial-services repository, includes documentation and assumptions checks in its quality control phase. Each normalization adjustment must be documented with its rationale. Citations must be included, in the form of document page numbers, URLs or data source references, and assumptions must be clearly stated and reasonable. The filename has to carry the company name and date, and the workbook is saved under this pattern:

```
CompanyName_DataPack_YYYY-MM-DD.xlsx
```